**How to give a central IT team access to Anthropic's human support (Claude Enterprise plan)**

On the Claude Enterprise plan, support contacts are the members who can open tickets with Anthropic's human support team. To extend that access to additional users, such as a central IT team, you designate them in a group through organization settings. You need to be a Primary Owner or an Owner to configure the setting.

**Before you start**

Confirm that the IT team's group already exists in organization settings. You can sync the group from your identity provider through SCIM, or you can create it manually. Either kind of group works, provided it is in place before you configure support contacts.

**Steps**

1. In organization settings, find the **Support contacts** section and toggle the feature on.
2. Select the groups whose members should receive human support. In this case, pick the IT team's group.
3. Check or uncheck **Always include Admins and Owners**.
4. Save your changes.

**Choosing in step 3**

The checkbox decides what happens to your organization's Admins and Owners. Checked, it extends human support to all of them, alongside the IT group you selected. Unchecked, it removes that human support access for Admins and Owners. If your only goal is to add the IT team while your Admins and Owners keep reaching Anthropic's human support team, leave the box checked before you save.